Visitors to an aquarium type questions into a C# tablet app, which creates each request message with a bare `new()` and a role assignment. Version 13.0.0 of the `Anthropic` package, the first to use Claude API version `2026-10-21`, rejects that line. `MessageParam` has become a union of three role classes, and the `Role` enums in `Anthropic.Models.Messages` and `Anthropic.Models.Beta.Messages` were removed.

The fix is to name the class for the role and delete `Role`:

```csharp
// v12
Messages = [new() { Role = Role.User, Content = "What do otters eat?" }],

// v13
Messages = [new UserMessageParam { Content = "What do otters eat?" }],
```

A shorter form, `new UserMessageParam("What do otters eat?")`, works as well. No cast is needed, because `UserMessageParam`, `AssistantMessageParam`, and `SystemMessageParam` each convert to the union implicitly.